Seeing the HTTP exchange behind a failed call in the Anthropic Go SDK takes two methods on `*anthropic.Error`, the type used for Claude API error statuses: `DumpRequest(true)` serializes the request and `DumpResponse(true)` serializes the response. A shorter record comes from the `err.Error()` text, which for an error status carries the status code plus the request ID if there is one. Reach the typed error, including its `RequestID`, with `errors.As`:

```go
var apierr *anthropic.Error
if errors.As(err, &apierr) {
	fmt.Println(apierr.RequestID)
	fmt.Println(string(apierr.DumpRequest(true)))
	fmt.Println(string(apierr.DumpResponse(true)))
}
```